# Platform reference: who grants EFS and how a workspace receives it

Obtaining Enterprise Frontier Safeguards (EFS) involves two separate matters: the organization gaining access, and a workspace being configured. EFS is in beta. It gives eligible organizations that use Claude's most capable models Zero Data Retention (ZDR), meaning that Anthropic does not retain their prompts and responses. It combines customer-owned storage, where Sealed Safety Data is written, with review of Safety Cases by the organization's own people.

## Access for the organization

- **Standard route:** Look at the Programs page in the Claude Console. If **Enterprise Frontier Safeguards** is absent, apply for it. After Anthropic confirms eligibility, an Organization Admin accepts the terms from the Programs page. The EFS setup guide for your platform covers the rest.
- **Claude Models on Google Cloud (Google managed):** Your Anthropic account team provides access.
- **Amazon Bedrock:** Access comes through AWS.

## Configuration for a workspace

- **Claude Platform:** EFS is turned on workspace by workspace, and no organization-wide switch-over is required. The remaining workspaces keep their configuration, including any on Legacy ZDR.
- **Claude Platform on AWS, with Legacy ZDR:** Create a new workspace and select **Enterprise Frontier Safeguards** during creation.
- **Claude Models on Google Cloud (Anthropic managed), with Legacy ZDR:** The same step applies, a new workspace with EFS selected as it is created.

Two Google Cloud offerings appear above with similar names. The account team route concerns the Google managed one, while the new-workspace step concerns the Anthropic managed one.